A solar installer's quoting tool runs each agent job in a fresh container. The developer's draft entrypoint parses IDs from the command line and loads an API key, and it is growing long.

For a per-session container on self-hosted Claude Managed Agents (beta), the Python entrypoint needs neither. `handle_item()` services one already-claimed work item (a queued job) and reads its IDs from the forwarded `ANTHROPIC_*` variables. The client takes no credential, because the worker uses the work secret from `ANTHROPIC_WORK_SECRET`.

```python
import asyncio
from anthropic import AsyncAnthropic
from anthropic.lib.environments import EnvironmentWorker


async def main() -> None:
    async with AsyncAnthropic() as client:
        await EnvironmentWorker(client, workdir="/workspace").handle_item()


asyncio.run(main())
```

The spawn script must forward those variables, including the secret, which `--on-work` doesn't set. The entrypoint should also turn SIGINT and SIGTERM into task cancellation, so that a stopped container still uploads memory changes.